Claude Design lost its separate window in Claude Desktop v20.3155.1, released on 2026-12-24. After that release, a link to Claude Design opened the Design page in Claude's main window, or it opened in the person's browser. The removal was listed among the general changes to the app, apart from the changes for the Code tab and for third-party (3P) deployments.